A postdoc browsing the folder of an overnight proof attempt wants to read only completed arguments. He worries that some result files stop mid-sentence, and that he might mistake one for a finished piece of reasoning.

In `/math-proof:siege`, the multi-agent skill of the math-proof Claude Code plugin, the file names settle this once a wave of workers has been checked. A worker can be cut off by a usage limit, an error or its turn limit. When it wrote something but never finished, the bookkeeping script's `answers` command reports that query as "partial" and moves the unfinished file to `DIR/{Q}.partial.md`, where `DIR` is the run directory and `{Q}` is the query's stem. The move is made so that a `.answer.md` file always means a finished answer. An unfinished attempt at `round2_q1` would therefore be at `DIR/round2_q1.partial.md`.